The Hive plugin for Claude lists three campaign column tools on its marketplace page: `addCampaignCrmColumn`, `addCampaignDeckColumn` and `addCampaignResearchColumn`. It also lists three tools for comments and reactions, namely `addCreatorComment`, `addPostReaction` and `addPostCommentReaction`. These six are part of a longer tool list for the plugin, which connects Claude to a user's Hive workspace.